`anthropic_beta_claude_tag_slack_channel` is a resource in the Anthropic Terraform provider, which is public beta software installed from the source address `anthropics/anthropic`. One instance of the resource represents one Slack channel that is set up for Claude Tag. It carries the settings that the channel stores itself or, with `include_inherited`, the settings that apply in the channel. Because the provider is pre-release software, Anthropic warns that breaking changes may require updates to a configuration.